A relationship manager has been pasting balance sheet lines into a chat box a few at a time, hoping Claude can piece the borrower together. The documents already exist: an underwriting workbook, three years of financial statements and a covenant package.

Claude Cowork can work from the files themselves, and there are two ways to supply them. The first is to drag the underwriting workbook, the statements and the covenant package into the conversation. The second is to give Claude access to the deal folder in the Claude desktop app, so that it reads the workbook from there.

With either route, Claude has the context for the first stage of a credit review: running the ratios, flagging where they trip policy thresholds, and pointing out model assumptions that disagree with the statements.